Rafael attached his conference talk outline from Google Drive to a Claude chat, got feedback, and rewrote the opening in the document. When he asked what Claude thought of the new opening, the reply discussed the old one.

A file added to a chat through the Google Drive connector's picker is a copy, made at the moment the file is picked. Edits made in Drive afterward aren't in that copy, so Claude was still working from the earlier outline.

Rafael has two ways to bring in the rewrite. He can add the file again in a later message by selecting **+**, then **Connectors**, then **Add from Google Drive**, which makes a fresh copy. Alternatively, with the Google Drive connector turned on in the conversation, he can ask Claude to read the file from Drive.